**Gap identification and the three scenarios**

Gap identification is the starting point of evaluation-driven Agent Skill development. Claude runs representative tasks with no Skill, and the author documents the specific failures or missing context. Three scenarios are then built to test those gaps. All of this happens before any extensive documentation is written, so that the Skill's instructions solve real problems and do not document imagined ones.